# Annotated listing: a Rust request to Claude Opus 4.7 on Amazon Bedrock

This fragment uses the Anthropic Rust SDK to call the Messages API on `bedrock-mantle`, one of Amazon Bedrock's endpoints for Claude.

```rust
use anthropic::{
    platforms::bedrock_mantle,
    types::messages::{MessageCreateParams, MessageParam},
};

let client = bedrock_mantle::ClientBuilder::from_env()
    .region("us-east-1")
    .build()?;

let question = MessageParam::user("Explain this log line.");
let params = MessageCreateParams::new("anthropic.claude-opus-4-7", [question], 1024);
let message = client.messages().create(params).await?;
println!("{}", message.text());
```

**The builder.** `ClientBuilder::from_env()` lives in `anthropic::platforms::bedrock_mantle`. Chaining `.region()` fixes the AWS region, and `.build()?` yields the client.

**The parameters.** `MessageCreateParams::new` is positional: model ID first, messages second, maximum tokens last.

**The model.** Opus 4.7 has open access, as does Claude Opus 4.8 (`anthropic.claude-opus-4-8`). The endpoint also serves Claude Opus 5 (`anthropic.claude-opus-5`) and Claude Opus 5.5 (`anthropic.claude-opus-5-5`), whose criteria appear under Amazon Bedrock model access in the AWS console.

**The output.** `message.text()` returns the reply text.

**The road not taken.** The listing uses the dedicated Mantle client, the only SDK route able to sign with SigV4 (AWS request signing). Python and TypeScript know it as `AnthropicBedrockMantle`. A program that holds a bearer token could build the standard client with `Client::builder()`, give `.base_url()` the value `https://bedrock-mantle.{region}.api.aws/anthropic` and give `.api_key()` the token. Java does the equivalent with `.baseUrl()` and `.apiKey()` on `AnthropicOkHttpClient.builder()`, Go with `option.WithBaseURL()` and `option.WithAPIKey()` on `anthropic.NewClient()`, and C# with `BaseUrl` and `ApiKey` on `AnthropicClient`. All of these standard-client setups are limited to bearer tokens.